An aquarium-hobby forum tags its old threads with a weekly bulk run through Claude. The developer wants that run to try a capability that is still in beta, and her first idea was to add the opt-in to the existing Ruby call on `client.messages.batches`.

For Message Batches in the Claude Ruby SDK, beta features take two changes. The call moves to the `client.beta.messages.batches` namespace, and a `betas:` argument is passed beside `requests:`, at the same level.

```ruby
batch = client.beta.messages.batches.create(
  betas: betas,
  requests: [{
    custom_id: "thread-1",
    params: {
      model: :"claude-opus-5-6",
      max_tokens: 16000,
      messages: [{ role: "user", content: "Suggest tags for a thread about cloudy tank water" }]
    }
  }]
)
```

The variable `betas` stands for the betas that the run opts into. Runs that use no beta feature stay on `client.messages.batches`.